**I keep mixing up Langfuse and LangSmith. Which of them can I send Claude traces to?**

You can send them to either one, although they are two separate products. Langfuse is an open-source platform for agent observability and evaluation. LangSmith is an agent engineering platform. Anthropic lists both as partners that can receive the OpenTelemetry traces created by the Claude API and the Anthropic SDK.

OpenTelemetry (OTel) is a vendor-neutral standard for this kind of data. With it, Claude can trace Messages API requests, tool uses, and Managed Agents sessions, where a trace is the full record of one request through your system. To get the data into Langfuse or LangSmith, set up SDK tracing in your code, API tracing in the Claude Console or with the Admin API, or both.